**What does one of those Insight blocks in Claude Code look like? How much is in it?**

In the Explanatory output style, which adds short explanations of Claude's coding choices, a block is headed `★ Insight` and holds two or three points about your codebase or about the code Claude wrote. Here is one that follows the addition of an API endpoint:

```text
★ Insight ─────────────────────────────────────
- Every route in this repo goes through the withAuth wrapper, so the new endpoint gets session checks without its own middleware.
- Rate limits are set per route in limits.ts, which is why this change adds an entry there rather than a global default.
─────────────────────────────────────────────────
```

Claude Code shows the block in the conversation, before or after the related code.